Partway through checking a long article, a newsroom fact-checking tool on `claude-fable-5-1` raised the effort level and added the rule "cite page numbers for every quote." Editors notice that both settings seem to lapse once the session is shortened.

The tool set them with mid-conversation system messages, which are `role: "system"` entries in `messages`. During compaction on the Claude API (beta, header `compact-2026-09-04`), any such entries among the summarized turns are summarized with the rest. Their text instructions and per-message effort levels stop applying from then on. Their tool changes can carry over, when the `inline-tools-2026-09-15` beta header is sent on the compaction request and on every request that includes the unmodified block.

To bring back the citation rule and the effort level, the developer states them again in a `role: "system"` message directly after the next request's new `user` message.